`--from` and `--from-trusted` pass a checkpoint file to `axt-verify`, Anthropic's verifier for the Access Transparency transparency log (beta). A checkpoint is a signed statement committing to the log's entries. With `--from`, the file's signature has to verify under the ECDSA key built into your release, or the tool exits with status `1`, a verification failure. With either flag, a file whose origin is not your organization's produces the same status.